**Starting Small and Across Functions: Pilots in Anthropic's Enterprise AI Transformation Guide**

Chapter 03 of Anthropic's Enterprise AI Transformation Guide is titled "Step 2: Launch a pilot." A pilot is an early, limited project in which an organization tries AI on real work. The chapter's premise is that a successful pilot does two jobs: it produces quick wins, and it builds organizational capability. Three instructions follow. Projects should be chosen carefully, their cross-functional potential should be showcased, and every experiment should be learned from rigorously.

On quantity, Anthropic suggests beginning with one or two projects, each of which demonstrates AI's value while adding to what the organization is able to do. The pilots should span different business functions so that AI's versatility becomes visible. The guide offers two examples. An internal chatbot might answer common IT and support questions and lighten the burden on the help desk. A coding agent like Claude Code could speed up software development while improving code quality across multiple business units.

Design matters as well as selection. The guide recommends pilots that reveal possibilities beyond their immediate scope, because people who watch a neighboring team succeed start to see uses in their own work. Legal teams that see marketing do well with content generation begin to imagine contract automation. Finance, having watched engineering demonstrate accelerated code review, envisions automated report generation. Anthropic calls this the cross-pollination of ideas and says it drives organic expansion beyond the initial implementation plans.